**A reply from Claude Code doesn't prove it used your sign-in**

Claude Code connected to Claude Models on Google Cloud (Anthropic managed) can answer a prompt while disregarding the Application Default Credentials sign-in made with `gcloud auth application-default login`. That happens when an environment variable points it to a file, which it uses in place of the sign-in. The variable is `GOOGLE_APPLICATION_CREDENTIALS`. Quit Claude Code, clear the variable in the terminal you launched from, then relaunch:

```bash
unset GOOGLE_APPLICATION_CREDENTIALS
claude
```